One session might need a text log and a binary export from the same system side by side. Both can be mounted for a Claude Managed Agents agent, up to the maximum of 500 files for each session. The log is a text file the agent can read, while the binary export is something it can process with appropriate tools. Neither is turned away for its format, because the supported file types in this beta feature cover any file type.